**Q: I'd like Claude to click around a desktop, drive a browser and keep notes between tasks. Which tools for that exist on Bedrock's mantle endpoint?**

The three you describe are all there. Claude in Amazon Bedrock (`bedrock-mantle`) supports tool use, including the Computer use tool, the Browser use tool and the Memory tool. The Bash tool and the Text editor tool are supported too.

What you won't find on `bedrock-mantle` are the server-side tools: code execution, web search, web fetch and advisor. Programmatic tool calling is also unavailable. Note that the Browser use tool is a different feature from web search and web fetch, so having it on this endpoint does not mean that those two work.